Family trees on a genealogy site are assembled by an agent, and a Python worker saves each step to the customer's timeline. The worker must survive disconnects without skipping or repeating steps.

With Claude Managed Agents and the Python SDK's beta sessions API, one generator handles this:

```python
def connect_with_consolidation(client, session_id):
    stream = client.beta.sessions.events.stream(session_id=session_id)
    history = client.beta.sessions.events.list(
        session_id=session_id,
    )
    seen = set()
    for ev in history:
        if not ev.processed_at:
            continue
        seen.add(ev.id)
        yield ev
    for ev in stream:
        if ev.id not in seen:
            seen.add(ev.id)
            yield ev
```

The stream is opened before the history is listed, since the stream never replays past events. A history event without `processed_at` is still queued, so the loop skips it and leaves it out of `seen`; the stream sends it once it is processed. Stream events pass through only when their ID is new.